**Add to Slack on an existing Claude install**

**Add to Slack**, the button on the Claude for Slack page (claude.com/claude-for-slack), can be used when the Claude app is already present in the workspace. It installs over the existing app, so the settings carry over. For that reason, a Slack workspace admin who is reinstalling or re-approving the app to grant missing Claude Tag permissions should not uninstall it beforehand.